A `budget` object placed in the body of `POST https://api.anthropic.com/v1/sessions` gives a Claude Managed Agents session (beta `managed-agents-2026-04-01`) a hard spend cap. Its `type` is `"limit"`, and `max_list_cost` holds the figure. Because `amount` is an integer string counted in cents, `"2500"` means $25.00. The cap is list-priced, is expressed in USD only, and has to be supplied when the session is created.

```bash
curl -X POST https://api.anthropic.com/v1/sessions \
  -H "Content-Type: application/json" \
  -H "x-api-key: $ANTHROPIC_API_KEY" \
  -H "anthropic-version: 2026-10-21" \
  -H "anthropic-beta: managed-agents-2026-04-01" \
  -d '{
    "agent": { "type": "agent", "id": "agent_abc123" },
    "environment_id": "env_abc123",
    "async_tools": { "type": "enabled" },
    "budget": {
      "type": "limit",
      "max_list_cost": { "amount": "2500", "currency": "USD" }
    }
  }'
```